**I'm not much of a designer, and I always worry my decks look amateurish. Will Docfarm tell me what's weak before I send something out?**

Its listing says so. Docfarm, a Claude marketplace plugin for hosting and sharing documents made with AI, offers instant scores and targeted suggestions covering three areas: design, content and storyline. The feedback is meant to arrive before sending, or as the listing puts it, "before you hit send." The listing also describes getting a score and design suggestions to turn an artifact, meaning the page, deck or other item that was built, "from a D into an A+." That grade phrasing is Docfarm's own claim.